A developer's weather kiosk keeps the first tool call from each Claude response and silently throws away the rest, because the screen walks through one city at a time.

Discarding calls is the wrong fix, since every `tool_use` block needs a matching `tool_result`. The Claude API can instead limit Claude to at most one tool call per response. In the Python SDK, only the `tool_choice` argument differs from a standard tool use request:

```python
client = Anthropic()

response = client.messages.create(
    model="claude-opus-5-6",
    max_tokens=1024,
    tools=[
        {
            "name": "get_weather",
            "description": "Get the current weather in a given location",
            "input_schema": {
                "type": "object",
                "properties": {"location": {"type": "string"}},
                "required": ["location"],
            },
        }
    ],
    tool_choice={"type": "auto", "disable_parallel_tool_use": True},
    messages=[
        {
            "role": "user",
            "content": "What is the weather in San Francisco and New York?",
        }
    ],
)
```

Setting `disable_parallel_tool_use` turns off multiple calls, while `auto` still allows a text-only answer.